**Q: We keep our internal docs in Confluence. What does the marketing plugin expect for a company wiki?**

The marketing plugin in Anthropic's GitHub repository anthropics/knowledge-work-plugins handles this through its Knowledge base category. Notion is the MCP server included for that category, and Confluence and Guru are listed as other options, so your tool is one that the plugin's `CONNECTORS.md` names. Plugin files refer to the category by the placeholder `~~knowledge base`, which stands for whatever knowledge base tool the user connects. The plugin's `.mcp.json` pre-configures specific servers, but any MCP server in the category works.